Beatrix administers developer tools at a manufacturing firm that hosts its own GitHub Enterprise Server. The engineers want an agent that fixes failing checks and merge conflicts on pull requests, and she has to confirm that their setup qualifies before promising anything.

The agent is PR Steward, currently in public beta. Beatrix has three things to check:

- **Hosting:** PR Steward works with repositories on github.com or on a connected GitHub Enterprise Server instance on port 443.
- **Plan:** it needs a Claude organization on a Team or Enterprise plan.
- **Organization configuration:** it isn't available to organizations with Zero Data Retention enabled, the HIPAA configuration applied, or customer-managed encryption keys.

Her server has to be connected and use port 443. One further limit applies to her: PR Steward skips a bot's pull requests unless the repository is on github.com, among other conditions.